On Monday morning, Claude stopped being connected to one of the company's Slack workspaces, and Wei, a platform administrator, wants a record of that change. He also wants to see what the channel managers, members assigned to look after a channel's setup, have altered.

For Claude Tag, Claude working in Slack channels, these events are in the Claude organization's audit log, which is read through the Compliance API. It records workspace disconnects, scope removals, and what channel managers change.

That log holds admin changes, not tasks. If Wei later wants to know which task Claude Tag carried out and for whom, he has to look elsewhere: the Slack thread, the work itself (such as a pull request that links back to its thread), or the connected tool's own audit log.